"Is it broken, or can this wait until the festival season ends?" The question comes from the organizer of a music-festival volunteer scheduler after her developer reports that Claude Opus 4.5, the model writing the shift summaries, is now marked Deprecated.

Nothing is broken. For Claude Opus 4.5, the Deprecated status says two things: the model is still functional, and it is no longer recommended. The shift summaries can go on being produced up to retirement, which is set for January 22, 2027.

The developer doesn't have to guess at a successor either. The recommended replacement is Claude Opus 5.6, which is the current model in the Opus family, and Anthropic provides a migration guide covering what changes when moving from Claude Opus 4.5 to Claude Opus 5.6.